**How do I show afterward that a Compliance API export run finished? Which response field has the checksum?**

There isn't one. The list endpoints of Anthropic's Compliance API return neither a checksum nor a `total_count` field, so the evidence of completeness has to come from your own run log. Record these values for each export:

- The cursor you started from, and the `last_id` at which the run ended.
- How many records the run exported.
- The timestamp of the run, plus the `request-id` of the final page.

A cursor is the opaque string that marks your position in the paginated results. Log it exactly as received, because cursor values must not be parsed.